A manager gets to confirm a new Common Room segment before Claude makes it: the name, record type and number of records are laid out first, and `commonroom_list_objects` is used to look for an existing segment with the same name. After creation, the manager hears which records went in and which were rejected and why. Claude follows with an offer to enroll those contacts or put them on a call list, work handled by the contact-actions skill. These steps are set out in the Common Room plugin's manager-report skill.